`irm https://claude.ai/install.ps1 | iex` is the command that installs Claude Code on Windows from PowerShell. It belongs to that shell, and CMD (the Command Prompt) has an installer command of its own:

```batch
curl -fsSL https://claude.ai/install.cmd -o install.cmd && install.cmd && del install.cmd
```

The two commands are not interchangeable. CMD does not recognize `irm`, and PowerShell reports that `&&` is not a valid statement separator when it receives the CMD line. Check which shell is open before pasting either one.